**Fallback credit token: replaced under Resumable Messages**

The fallback credit token gives way to the resumption token whenever a Claude API request enables Resumable Messages (beta header `resumption-2026-10-08`). The credit itself is unchanged: the resumption token gives the same fallback credit. That credit is tied to having a token. If a refusal comes without one and the client starts the turn again on another model, no fallback credit applies.